Priya, a data engineer, runs a coordinator agent and two assistants in a nightly Python job. The coordinator prints its answer, yet the assistants are still sitting there waiting for messages that will never come. She has been thinking of prompting them to say goodbye on cue.

No goodbye is needed in the fixed N-agent team pattern from the Claude Cookbook recipe "Async multi-agent orchestration", built on the Anthropic Python SDK and asyncio. The lead's completion ends the whole run. The helpers are background asyncio tasks held in `helper_tasks`, the lead's `run_agent` loop is awaited inside a `try`, and a `finally` block cleans up:

```python
try:
    return await run_agent(
        hub,
        "lead",
        system=TEAM_SYSTEM.format(name="lead", peers=names[1:]),
        first_user_turn=TASKS["lead"],
    )
finally:
    for t in helper_tasks:
        t.cancel()
    await asyncio.gather(*helper_tasks, return_exceptions=True)
```

Here `hub` holds the shared inboxes, `TEAM_SYSTEM` is the system prompt template, and `TASKS` holds each agent's task. Every helper is cancelled first and then awaited with `return_exceptions=True`.